**Q: I'm new to paid social, and honestly the ad dashboards overwhelm me. How would I actually set up a campaign with Adspirer Social Ads?**

You describe what you want in conversation instead of working through dashboards. Adspirer Social Ads, an agent for Meta Ads (Facebook and Instagram) and TikTok Ads in the Claude marketplace, takes an objective and builds it out into structured campaigns, ad sets and ads. The example objective in its listing is "more purchases under a $30 CPA", where CPA is cost per acquisition. The work doesn't end at setup, since the listing says the agent keeps working after launch. Any new campaign it builds starts paused.